During a live debate hosted in Zoom, the moderator wants the current speaker's video to grow and shift to a new spot. Kwame, who builds the app, looks for a call that changes a video already on screen and finds none.

The Zoom Apps SDK Layers API has no in-place update for drawn elements. To move, resize or adjust something on the canvas, the app clears it first and then redraws it. For a participant, that means `clearParticipant` followed by `drawParticipant` with the new position and size:

```javascript
// Move a participant
await zoomSdk.clearParticipant({ participantUUID: uuid });
await zoomSdk.drawParticipant({ participantUUID: uuid, x: 100, y: 200, width: 640, height: 480, zIndex: 1 });
```

Both calls take the same `participantUUID`, the meeting-specific identifier of the speaker. Kwame runs this pair each time the moderator changes the layout.